**Q: Web fetch tool filter, Claude API beta. What goes in the `tools` list?**

Each entry is a `BetaWebFetchURLSourceToolReference`, an object with two fields: `type`, which is always `"tool_reference"`, and `name`, a string.

```json
{"type": "tool_reference", "name": "my_tool"}
```

Here `my_tool` stands in for one of your own tool names. It must match a tool declared in the `tools[]` of the same request. These references belong to the tool filters of `BetaWebFetchURLSources`, the beta Messages object that decides which sources supply URLs for web fetch. A filter set to `only` uses just the named tools' results, and one set to `except` uses every result but theirs.